**I told Claude to leave the worktree and delete it, and the tool refused. What's missing?**

If a `WorktreeCreate` hook made that worktree, the refusal is normal. `ExitWorktree` is the Claude Code tool that Claude uses to exit and remove a worktree during a session, and for a hook-created worktree you should expect it to decline the removal unless Claude passes `discard_changes: true` in the call.

When Claude does remove the worktree through `ExitWorktree`, Claude Code runs your `WorktreeRemove` hook if you have one configured. Have that hook check for uncommitted work before deleting, because Claude Code looks for changes only with git.